A veterinary clinic's booking assistant, built on Claude Managed Agents, freezes whenever it asks the practice system for open slots. The developer tried patching a live session so that the agent would keep talking to pet owners during the lookup, and found no update that does it.

The feature that fits is async tools, which let the agent work and reply while its tool calls run. A session has them only if it was created with them, so the setting belongs in the create call, shown here with the Python SDK:

```python
session = client.beta.sessions.create(
    agent=AGENT_ID,
    environment_id=ENVIRONMENT_ID,
    async_tools={"type": "enabled"},
)
```

Sessions already open keep whatever they started with, since no session update turns async tools on or off. The model must support them, the SDK must be the latest version, and the clinic's client has to be updated first, because async tools change how calls are answered.